**Design note: one confirmation helper for both kinds of tool call**

A Java service that drives Claude Managed Agents sessions (Anthropic Java SDK, `client.beta()` API) sees tool calls as two event types: agent tool use and MCP tool use, the latter being a call to a tool on an MCP server. Either can arrive with an evaluated permission of `ASK`, meaning that the call is paused for the client's decision. Both take an identical reply, a user tool confirmation event, so we build that reply once.

```java
BiConsumer<String, Boolean> confirm = (toolUseId, allow) ->
    client.beta().sessions().events().send(session.id(), EventSendParams.builder()
        .addEvent(BetaManagedAgentsUserToolConfirmationEventParams.builder()
            .toolUseId(toolUseId)
            .result(allow
                ? BetaManagedAgentsUserToolConfirmationEventParams.Result.ALLOW
                : BetaManagedAgentsUserToolConfirmationEventParams.Result.DENY)
            .build())
        .build());
var ask = Optional.of(BetaManagedAgentsAgentEvaluatedPermission.ASK);

// inside the event loop
if (event.isAgentToolUse()) {
    var call = event.asAgentToolUse();
    System.out.println("\n[Using tool: " + call.name() + "]");
    if (call.evaluatedPermission().equals(ask)) confirm.accept(call.id(), approve(event));
} else if (event.isAgentMcpToolUse()) {
    var call = event.asAgentMcpToolUse();
    if (call.evaluatedPermission().equals(ask)) confirm.accept(call.id(), approve(event));
}
```

The helper takes the tool-use event's `id()` and a boolean, which it maps to `ALLOW` or `DENY`. The constant `ask` wraps the `ASK` value (its class is in `com.anthropic.models.beta.sessions.events`) in an `Optional` for comparison with `.equals(...)`.

Policy stays apart from transport. `approve` is our function: it asks a person or evaluates our own rule, and in unattended runs it denies the call.